The description of an AskUserQuestion option is the explanatory text that accompanies its label when a Claude Code slash command asks the user to choose. According to the interactive-commands reference of the plugin-dev plugin's command-development skill, it should stay within 1-2 sentences, explain what the option means and mention key benefits or trade-offs, so that the user can make an informed decision. An example:

```typescript
{
  label: "JWT",
  description: "Stateless, good for APIs"
}
```